**I've built agents for a while and I'm wary of sessions that are all slides. I assume the Code w/ Claude 2026 session "Tool, skill, or subagent? Decomposing an agent that outgrew its prompt" is just a lecture on design principles, right?**

No, according to its description the session is hands-on: "You'll learn the decision framework by doing." Participants inherit an existing inventory agent that runs to 402 lines. They then decompose that agent live on Claude Managed Agents, deciding which logic belongs in a tool, a skill, or a subagent. After every change they run evals, meaning evaluations of the agent, "to see what flips." The framework is taught through that cycle of changing the 402-line agent and rerunning evals.